Cowork adds "structured workflow capability," in the words of Thomson Reuters CTO Joel Hron. He told Anthropic that Claude Enterprise had already produced strong adoption beyond engineering, with product, operations and business teams using it heavily. With Cowork, he said, non-developers can move further into automation and light prototyping using the documents and data they handle every day. Hron added that the company was still in pilot mode but that early signals were strong.